Last season's size charts keep finding their way into Claude conversations at a fashion label, and the designers then get answers based on outdated measurements. The IT lead's only defense so far is a pinned chat reminder. She wants software to refuse the upload itself.

Inference hooks, available only to Claude Enterprise organizations, can put that decision in her hands. The label runs an AI security server, an HTTPS service that Anthropic calls for allow or deny verdicts. When a member uploads a file that a file check covers, Anthropic sends the server a file frame. It arrives before the file is stored and before the file reaches Claude, and one verdict settles that upload.

Two conditions apply. File checks are in beta, and file frames go only to organizations that have **Check files** on, so that setting has to be enabled before her server receives any.